"Owned by Priya's team, see the Q3 planning board" is the label that a developer drafted for the saved notes of a wedding-photography scheduling agent. It would help a coworker, yet it tells the agent nothing about what is inside.

The label is the `description` of a Claude Managed Agents memory store (public beta), a set of small text documents that persists across sessions. That field is passed to the agent so that it knows what the store holds. Its reader is the model, and it should be written accordingly, naming the contents in terms the agent can act on. A better Python version:

```python
store = client.beta.memory_stores.create(
    name="Venue Notes",
    description="Lighting conditions, parking and setup times for each wedding venue.",
)
```

Guidance that applies to one session only goes in the optional `instructions` field (up to 4,096 characters) when the store is attached through `resources[]`.